**`repository_checkout_error` and `repository_clone_error`**

`repository_checkout_error` is the `session.error` type, in the Claude API's beta Managed Agents sessions, for a requested branch or commit that does not exist in the repository. `repository_clone_error` is a separate type which states that the repository could not be cloned. Each error object provides `message`, `retry_status` and a `repository_url` field that may be a string or null.